**`uri`, `frontmatter` and `resources` in a `skills/list` entry**

`uri`, `frontmatter` and `resources` are the three required fields of every entry returned by `skills/list`, the method that enumerates a server's skills in SEP-2640, the Model Context Protocol (MCP) Skills Extension proposal created on 2026-04-23 (Final, historical record). A skill is a directory whose `SKILL.md` file holds agent instructions. `uri` is the resource URI of that `SKILL.md`, for example `skill://git-workflow/SKILL.md`. `frontmatter` is a verbatim copy of the file's YAML frontmatter, rendered as JSON. `resources` describes the skill's files.